A deferred tool call is a call held until the user gives additional input. In Claude Code a hook can defer a call, and Anthropic's guide "Building always-on agents" applies the same pattern to always-on agents. On deferral, the run ends and the session (the transcript) is saved mid-call. The request is shown to the user, for example through an interactive card built with MCP Apps. The answer comes back as an event in the event inbox and starts a new run that resumes the saved session. Meanwhile the worker that starts runs can pick up other events, so the agent isn't blocked.